**Q: When does Claude Code's own safety check kick in for Auto mode on a gateway, and is it free?**

It isn't free. Until it ends on February 16, 2027, Claude Code's built-in safety check works in two situations on a Claude Desktop LLM gateway deployment: it reviews Auto mode actions on devices where the model provider's review is turned off, and it can take over when the provider's verdict on an action doesn't arrive. In both cases it sends its own requests through your gateway, and your organization is billed for them like any other usage.